A logistics company's tooling engineer already has a reviewer agent and an environment for it. Now she needs to start one named run per review, with the routing service's code attached. In Claude Managed Agents, that run is a session, created in Python with `client.beta.sessions.create`. The `agent` argument points to the existing agent by ID and version, and `environment_id` points to the existing environment. The call also passes `async_tools={"type": "enabled"}`. The `title` argument names the session, while `resources` attaches items such as a GitHub repository.

```python
import os

session = client.beta.sessions.create(
    agent={"type": "agent", "id": agent.id, "version": agent.version},
    environment_id=environment.id,
    async_tools={"type": "enabled"},
    title="Code review session",
    resources=[{
        "type": "github_repository",
        "url": "https://github.com/owner/repo",
        "mount_path": "/workspace/repo",
        "authorization_token": os.environ["GITHUB_TOKEN"],
        "checkout": {"type": "branch", "name": "main"},
    }],
)
```